**An error after scheduling a compaction with `ContextManagement` set**

A Go program calls `runner.CompactBeforeNextTurn()` on an Anthropic Go SDK tool runner (beta `compact-2026-09-04`), and the following `NextMessage()` or `NextStreaming()` returns an error with no summary request sent. One cause is the content of `ContextManagement`. The runner normally leaves that param out of the summary request and sends it again later. If the param contains a compaction edit of its own, though, the runner discards the pending compaction and reports the error. The edit in question is `compact_20260112`.